Files that members add to a chat or to a project have their sensitivity labels shown in the Compliance API Activity Feed, the reverse-chronological record returned by `GET /v1/compliance/activities`. An organization reviewing uploads can read the label information from the same feed that reports its other activity. The labels in question are Microsoft Purview sensitivity labels, known as MIP labels.